Eighteen months for trademarks and 4 years for patents are the thresholds at which a still-`pending` application draws a flag in Anthropic's ip-legal plugin. Past 18 months from filing, a trademark application may be waiting on a response to an action, so it is marked for a status check at the office. A patent that remains `pending` more than 4 years after filing is marked for a prosecution check. Both tests form the registration gaps check of `/ip-legal:portfolio --audit` in the claude-for-legal repository.